**Send first or stream first?**

*New here. For live text from a Claude Managed Agents session in Python, does call order matter?*

Open the stream first. Event deltas, the beta live previews of response text, reach only an opted-in connection that is already open when the model request starts. A connection opened afterward gets no deltas for that in-flight event, and you can't re-request the ones you missed.

With an existing `client` and `session`:

```python
with client.beta.sessions.events.stream(
    session.id, event_deltas=["agent.message"]
) as stream:
    client.beta.sessions.events.send(
        session.id,
        events=[
            {
                "type": "user.message",
                "content": [{"type": "text", "text": "List the open tasks."}],
            },
        ],
    )
    for event in stream:
        if event.type == "session.status_idle":
            break
```

The message is sent inside the `with` block, after the opted-in connection exists.